**Move to project** in Claude Code Projects (public beta) archives the original claude.ai chat or cloud session, and that archived original is deleted automatically, 14 days after the move at the earliest. The thread stays in the project. Some originals aren't deleted automatically, including anything you moved before you first saw a 14-day notice in the move dialog. You can't stop the 14-day deletion for a chat. To keep a cloud session, unarchive the original within 14 days of the move.